A support engineer edited a settings file for the link between Claude and her team's private server, yet nothing changed. An hour earlier the secure connection had failed outright. She wants a list of known pitfalls.

The `/create-docker-mcp-tunnel` command in Anthropic's mcp-tunnels plugin carries a troubleshooting matrix for its MCP tunnel setup. It covers five problem areas:

- TLS handshake failures
- the gotcha that `routes` must be a map
- the `tls.key` permission issue
- the trap that config is not hot-reloaded
- upstream IP validation, the proxy's check on the addresses of upstream servers

Her unchanged behavior matches the fourth item, because the running stack does not pick up config edits on the fly. Her earlier failure may fall under the first. The same command also covers the operational basics for token rotation and certificate renewal.